**Format of Claude Code in Action**

Claude Code in Action, a Claude Academy course about running long and lightly supervised Claude Code sessions, contains 9 lessons. It takes about 1 hour to work through and includes 1 quiz. The course also awards a completion badge. Its lessons cover how to steer, configure, automate and verify Claude Code work.